**Q: What request does a plain Azure VM make to get the Microsoft Entra token for Anthropic's Workload Identity Federation?**

VMs and VM Scale Sets send a GET to the Azure Instance Metadata Service (IMDS), which returns a token for the attached managed identity. In Python:

```python
import requests

response = requests.get(
    "http://169.254.169.254/metadata/identity/oauth2/token",
    headers={"Metadata": "true"},
    params={"api-version": "2018-02-01", "resource": "api://<APP_ID>"},
    timeout=5,
)
response.raise_for_status()
entra_token = response.json()["access_token"]
```

Swap `<APP_ID>` for the client ID of the app registration that represents the Claude API audience. With multiple user-assigned identities, add `client_id=<IDENTITY_CLIENT_ID>`. Omit it, and the request silently falls back to a system-assigned identity if one is enabled, then fails your federation rule's `oid` match. Without a system-assigned identity, it fails outright.